# What a Claude Code subagent knows when it starts

Every Claude Code subagent except a fork begins in an isolated, empty context window. Your full conversation history is not there, nor are the skills you invoked or the files Claude already read. These pieces make up its starting context instead.

**Task message.** Claude writes a delegation message summarizing the job, and the subagent works from it. In auto mode, copies of your recent messages can come along too.

**System prompt.** This is the agent's own prompt with environment details appended by Claude Code. A custom subagent supplies its prompt in the markdown body or the `prompt` field.

**Preloaded skills.** Skills listed in the agent's `skills` field arrive in full. Built-in agents preload none.

**CLAUDE.md files.** The subagent gets each level of the hierarchy that the main conversation loads: `~/.claude/CLAUDE.md`, project rules, `CLAUDE.local.md`, managed policy files, and `AGENTS.md` files loaded as project instructions. The built-in Explore, Plan, and `web-fetch` agents go without them, and a subagent with `omitClaudeMd` loads less.

**Git status.** Claude Code snapshots the repository at launch. A subagent in its own worktree of that repository sees the worktree's branch, status, and recent commits. There is no snapshot outside a Git repository or when it is turned off (see `includeGitInstructions`), and Explore and Plan never receive one.

**Sibling roster.** This system reminder names `main` and every other named agent in the session, each usable as the `to` value of `SendMessage`. It requires two things: `SendMessage` among the subagent's tools, and at least one other agent with a name, either assigned by Claude at spawn time or held as an agent team teammate. Agents named after the subagent starts are missing from it.